**`otlpEndpoint` and the other OTLP export keys**

`otlpEndpoint`, `otlpProtocol` and `otlpHeaders` set the endpoint, protocol and headers for OTLP (OpenTelemetry Protocol) telemetry export in Claude Desktop on 3P, the third-party deployment of the desktop app. `otlpAuthMode` appears in the app as "Collector authentication", `otlpHeadersHelper` as "OTLP headers helper script", `otlpResourceAttributes` as "Resource attributes", and `otlpDesktopLogLevel` as "Desktop telemetry export level". These keys are in the Telemetry & updates category, which also contains `usageTags` ("Tags"). All eight work with the Admin Console too.